**Q: What does `chronograph-lp-analyst` do? I want one thing that spans the whole analysis.**

`chronograph-lp-analyst` is the orchestrator in the Chronograph LP plugin, which is listed in the Claude marketplace. The listing calls it an "End-to-end LP portfolio analysis orchestrator", where LP means limited partner, the investor in a fund. Its scope takes in all four areas that the plugin covers: cashflow forecasting, commitment pacing, look-through exposure scans, and preparation for meetings with a GP (the fund manager). Everything it does is drawn from permissioned Chronograph data. The plugin's four other agents each address one of those areas, while `chronograph-lp-analyst` covers the full set.